**Q: I'm writing error handling for a client of the Claude Messages API and came across a type about an "available tools limit". What string should my code match on?**

Match on `"available_tools_limit_exceeded"`. The Claude Messages API defines an object type named `AvailableToolsLimitExceededErrorDetails`, and the one field listed for it is `error_code`, which is fixed to that string:

```json
{ "error_code": "available_tools_limit_exceeded" }
```

Note that the field is called `error_code`, and that the value is written in lowercase with underscores, while the type name uses capitalized words and ends in `ErrorDetails`.